Retry logic for Claude batch jobs in Go should keep two piles: requests to send again, and requests to repair first. Expired requests go in the first. Those that failed with `"invalid_request_error"` go in the second, stored with the error message.

```go
switch r := result.Result.AsAny().(type) {
case anthropic.MessageBatchExpiredResult:
    resubmit = append(resubmit, result.CustomID)
case anthropic.MessageBatchErroredResult:
    if r.Error.Error.Type == "invalid_request_error" {
        needsFix[result.CustomID] = r.Error.Error.Message
    }
}
```

In the Go SDK for the Message Batches API, those cases are `anthropic.MessageBatchExpiredResult` and `anthropic.MessageBatchErroredResult`.